**The "inviolable line" of the fraud-detection skill**

"The inviolable line" is the name that the fraud-detection skill in Anthropic's anthropics/healthcare repository gives to its central rule. The model is free to adjudicate, explore and narrate. The limit, in the skill's words, is that "any dollar or rule allegation must trace to a detect-stage deterministic recompute". Detect is the first stage of the skill's workflow, run with no model calls, and the recompute is the gate implemented in `scripts/gate.js`.